**Can I assume anything that works in a Messages API call also works inside a managed agent? We use Claude through Google Cloud.**

That assumption doesn't hold. On Claude Models on Google Cloud (Anthropic managed), only some Messages API features also work with Claude Managed Agents. Two that do are the Files API and the MCP connector. The MCP connector is in beta, and so are its client-side MCP helpers, while the Files API has no beta label.

For any other Messages API feature you want an agent to use, open that feature's documentation page and read what it says under **Availability**. That's where the details are, and it's also where you can see which models support the feature.